**Q: Our production traffic to Claude goes through a cloud provider. I'd budgeted the Team plan's API credits as an offset to that bill, given that we use the Claude Console with it. Is that right?**

That offset won't happen, so take it out of the budget. The API credits included with Claude Max, Ultra, and Team plans can only be used on the Claude Platform, and no cloud platform is covered. Using the Claude Console with your cloud platform doesn't create an exception.

The credits do pay for work in the Console organization linked to your plan that uses the Claude API, Claude Managed Agents, the Claude Agent SDK, or the Console playground. Any Claude usage that runs through the cloud platform stays outside what these credits cover.